One Messages API request can qualify for zero data retention and still fall outside HIPAA eligibility. That is the case when a call to `/v1/messages` on Claude Platform contains `context_management`. The zero data retention side holds with an exception, since Covered Models are subject to restrictions, while the HIPAA side is marked not eligible. The beta feature behind these terms is context editing, which selectively removes old tool results and thinking blocks from a growing conversation history.